**How do I phrase a request so Claude pulls a company's fundamentals?**

Name the integration, the metrics and the time period. With the Daloopa integration enabled in Claude (Daloopa provides SEC filings and fundamentals, and may require its own subscription or API key), a prompt for Microsoft looks like this:

```
Using Daloopa, retrieve Microsoft's revenue, operating margins, and free cash flow for the last 12 quarters. Also pull segment revenue breakdowns for the same period.
```

Revenue, margins and free cash flow give you the core metrics for assessing operational performance and cash generation. The segment breakdown shows which business units drive growth and profitability.